A subtitling service for documentary films keeps a runbook that records where each part of its stack runs. The row for its translation agent on Claude Managed Agents (beta) is blank under "model location", and the developer would like to set that location deliberately.

The setting is `model.inference_geo`, the Managed Agents control for data residency. It pins the geography in which model inference runs. Because it is part of `model`, it belongs on the agent, the persisted config created with `POST /v1/agents`, and it is not a top-level field of `sessions.create()`. An existing agent gets it through an update with `POST /v1/agents/{id}`.

When one job needs a different geography, that single session can override the agent's value, so no second agent is required. A roster uniformity rule also applies to `inference_geo`, which the developer needs to account for before giving this agent a multi-agent roster.